The checkout button on Ingrid's test site does nothing when clicked. She has been copying red error text out of the browser's developer tools, pasting it into a chat window, then returning for more whenever a follow-up question comes up.

Claude in Chrome removes that back and forth. The extension can read browser console output, including errors, network requests, and DOM state (the current structure of the page). Ingrid opens the side panel by clicking the Claude icon in the Chrome toolbar and asks Claude to look at what happens when the button is pressed, so she can identify and debug the issue without leaving the browser.

The same ability serves a build-test-verify workflow with Claude Code: build in the terminal, deploy to a URL Claude can reach, then test and debug in Chrome. Claude in Chrome requires a paid plan.